**Decision guide: context window settings for Claude Code behind a Claude apps gateway**

Claude Code terminal sessions that sign in to a Claude apps gateway through `/login` use the 1M context window for Opus 4.7 and later, Sonnet 5 and later, Haiku 5.5, and the Fable models. By default they compact near the auto-compact window tuned for the model, which is 400K tokens on these models. A developer on a version before v2.1.334 has to update to get these defaults. A managed policy in `gateway.yaml` can change the behavior in three ways.

| Goal | What to put in the policy | Approval dialog |
| - | - | - |
| Compact at the 200K boundary | `CLAUDE_CODE_AUTO_COMPACT_WINDOW: "200000"` in `env` | Not shown |
| Turn off 1M context | `CLAUDE_CODE_DISABLE_1M_CONTEXT: "1"` in `env` | Each developer approves it in interactive sessions |

The third option keeps the full window: place your organization's `modelSettings` entries in the policy's `cli` block, or in its `code` block if the policy uses that key.

Choose `CLAUDE_CODE_AUTO_COMPACT_WINDOW` when earlier compaction is the aim. The variable covers every model, and model IDs that end in `[1m]` are no exception.

```yaml
managed:
  policies:
    - match: {}
      cli:
        env:
          CLAUDE_CODE_AUTO_COMPACT_WINDOW: "200000"
```

Choose `CLAUDE_CODE_DISABLE_1M_CONTEXT` when Claude Code should treat every model as having a 200K window. In interactive sessions it takes effect only after the developer approves it in the security approval dialog, the prompt that Claude Code shows before applying sensitive pushed settings. If a developer declines that dialog, Claude Code exits the session rather than applying the policy.